How many separate Office Agent sessions used a skill in Word or another Office product? Claude Enterprise organizations can answer this with Get Skill Usage, the Claude API call `GET /v1/organizations/analytics/skills`, which requires the `read:analytics` scope. Two cautions apply to the number. A query over a date range yields an approximation whose typical error is below 2%, and an aggregated row holds null when no distinct count can be computed. The field is `distinct_session_skill_used_count`, found in each of the `excel`, `outlook`, `powerpoint` and `word` entries of `office_metrics`.